A university's vice president for administration is expanding an AI program from admissions to several other offices. Meetings keep stalling. Nobody can say whether the program is working, and when two offices want different things, nobody has the authority to choose.

Anthropic's article "Deploying AI from pilot to production", dated September 14, 2026, names a cause that fits. It says that without a single owner responsible for AI costs and outcomes, it becomes difficult to measure success, make tradeoffs and maintain accountability as an AI program scales. The article makes this point right after citing Accenture's September 2026 Tokenomics research, which found that 42% of organizations relied on shared IT and finance accountability with no such owner. For the vice president, the question to put on the agenda is who, by name, is responsible for both the program's costs and its results.